Months into a new position, a research scientist still describes his goal as doing important work on engineered cells, and he has not started an experiment. The Parameter Fixation Strategy skill in Anthropic's bio-research plugin treats "impactful cell engineering" as its example of an under-constrained project. Nothing specific is fixed, and the problem is paralysis from too many options.

The skill's solution is to fix one meaningful constraint, and it offers three ways to do so. Option A is to fix the CAR-T platform and find the best applications. Option B is to fix autoimmune disease and find the best cell engineering approach. Option C is to fix a specific rare disease and let methods emerge. Each option commits him to a single choice and leaves the remaining ones open.